**Diagnosing spending refusals that an app can't inspect**

An app using Linked billing (beta) on the Claude API has no view of the monthly cap a customer set for it, or of how much of that cap is consumed. When billed requests stop for spending reasons, the customer has to investigate by looking at their cap for the app, their organization's **Monthly spend limit**, and their credit. Any one of the three can be responsible, and all produce the same error without identifying the cause: `linked_organization_spend_limit_reached`.